**Reading the Mollie listing: stated scope and named tools compared**

Mollie's plugin page in the Claude marketplace on claude.com describes the product at two levels. A short description says what Mollie covers, and a list of tools shows what the Mollie MCP server, the component that exposes the Mollie API to AI agents, offers by name. Setting the two side by side shows how they relate.

**The stated scope.** Five areas appear in the description of Mollie: payments both online and in person, subscriptions, funding, reconciliation and fraud prevention. The reason given for this breadth is "so growth never means more providers." The page adds a claim about the server itself, namely that it searches Mollie's documentation and support library instantly and supplies accurate answers on demand.

**The named tools.** The tool names are more granular, and each begins with a verb. Two families illustrate the pattern.

Payment links appear with three verbs. An agent has `CreatePaymentLink`, `GetPaymentLink` and `AggregatePaymentLinks`, which pair the same object with Create, Get and Aggregate.

Balances, settlements and invoices lean towards retrieval. Five of the six names in this family begin with Get: `GetBalance`, `GetBalanceReport`, `GetNextSettlement`, `GetOpenSettlement` and `GetInvoice`. The sixth, `CreateSalesInvoice`, is the only one of the six that begins with Create.

**How the two levels differ.** The description speaks in broad business categories, while the tools are named after specific objects such as links, balances and settlements. Mollie's page does not say which tool serves which of the five areas.